Whether a web feature needs a fallback, an alternative for browsers without support, depends on its status. A "Baseline Widely available" feature needs none, while a newer one calls for progressive enhancement, the practice of adding it over a base that functions on its own. Telling these two cases apart, and giving nuanced fallback recommendations for each, is one function of the Modern Web Guidance skill in the Claude marketplace.